A built-in or official Claude Code plugin can record an event as a first-party analytics row, with rows going out in batches. Other installed plugins cannot: their rows and marks are refused. Nothing at all is sent wherever Claude Code's analytics are off. The mechanism is a pair of events, `log` and `mark`, on `$.telemetry`, a noun that gets added to the engine's `$` in the `engine.create` fold when the engine lacks it. The built-in mod that hooks those events and adds that noun is called `telemetry`.